Someone who calls Claude through Vertex AI and searches Anthropic's docs for that platform should look for the title "Claude Models on Google Cloud (Google managed)". Facts about Vertex AI, such as its lack of web fetch and message threads, belong under that title. They do not carry over to the offering whose name ends in "(Anthropic managed)", which is distinct and whose feature support can't be inferred from Vertex AI.